**`Stop`, `StopFailure` and `Interrupt`**

`Stop`, `StopFailure` and `Interrupt` are hook events (points where your callback runs) in the Claude Agent SDK. `Stop` works in Python and TypeScript and fires when agent execution stops, for example to save session state before exit. `StopFailure` is TypeScript-only and fires when the turn ends with an API error instead of a normal stop, which suits logging failures or sending alerts. `Interrupt`, also TypeScript-only, fires when an interrupt ends the main conversation's turn and can log the interrupt's source and reason.